**Q: I'm new to writing Claude Code plugins and keep seeing files like `.claude/my-plugin.local.md`. What goes inside one, and is there a guide to reading them from a shell script?**

A: A `.claude/plugin-name.local.md` settings file is markdown with YAML frontmatter. The frontmatter sits between two `---` lines and holds fields that can be strings, numbers, booleans or lists. A markdown body follows it and can be extracted separately for prompts, documentation or additional context.

```markdown
---
field1: value1
field2: "value with spaces"
numeric_field: 42
boolean_field: true
list_field: ["item1", "item2", "item3"]
---

# Markdown Content

This body content can be extracted separately.
```

The guide you want is `parsing-techniques.md`, a reference on parsing these files in bash scripts. It belongs to the plugin-settings skill of the plugin-dev toolkit in Anthropic's claude-plugins-official GitHub repository.